A contractor hired to finish a dentist office's appointment reminder app wants to ship it with Claude, no server and no embedded key. Before the kickoff call, she needs to know what access to request from the client.

The route is App Attest in Claude for Foundation Models, the beta Swift package for Apple's Foundation Models framework (OS 27 betas, Xcode 27 beta). With it, each installation proves it is a genuine build and receives a short-lived token. Setup has three prerequisites:

1. The Apple Developer Team ID, which is entered when registering the app.
2. The admin role in the Claude Console organization.
3. The **App Attest** capability, added to the app target in Xcode under **Signing & Capabilities**.

She can add the capability herself, but registering the app in the Claude Console calls for someone holding that admin role.